To tell your tools which Google Cloud project and which workspace to use with Claude Models on Google Cloud (Anthropic managed), set the two IDs in your shell environment. The SDK client, which is in beta, reads them from there. So does the `ant` CLI, although a CLI version without support for this offering ignores them. The project goes in `ANTHROPIC_GOOGLE_CLOUD_PROJECT` and the workspace, whose ID begins with `wrkspc_`, goes in `ANTHROPIC_GOOGLE_CLOUD_WORKSPACE_ID`:

```bash
export ANTHROPIC_GOOGLE_CLOUD_PROJECT="my-project-id"
export ANTHROPIC_GOOGLE_CLOUD_WORKSPACE_ID="wrkspc_01AbCdEf23GhIj"
```